**When I pass several filter values to Claude's Usage and Cost Analytics API over plain HTTP, how do I write them, and is it AND or OR?**

Both apply, at different levels. Values within one filter combine with OR, while separate filters combine with AND. In the query string of this beta API, write each filter in bracket notation and repeat it once per value, up to 100 values per filter:

```text
models[]=claude-opus-5-6&models[]=claude-sonnet-5&workspace_ids[]=wrkspc_01JwQvzr7rXLA5AGx3HKfFUJ
```

Those parameters match usage whose model is `claude-opus-5-6` or `claude-sonnet-5` and whose workspace is the one listed. Direct HTTP requests also need the `anthropic-beta: analytics-usage-cost-2026-08-24` header and an `anthropic-version` header.